**Q: Need numbers for finance: per-token rates for Claude Fable 5.2 versus Claude Opus 5, including cached prompts.**

Per million tokens, Claude Fable 5.2 charges $8 USD for input and $40 USD for output. Claude Opus 5 charges $5 USD and $25 USD, so both rates rise with the move.

Prompt cache reads go the other way: $0.20 USD per million tokens on Claude Fable 5.2, against $0.50 USD on Claude Opus 5. Cache read prices differ by model, so use each model's own figure. As an example, a million input tokens plus a million output tokens cost $48 USD on Claude Fable 5.2 and $30 USD on Claude Opus 5. Fast mode has separate prices.